**Reaching terminal, IDE extension, and Agent SDK sessions**

Developers who run Claude Code in a terminal, in an IDE extension, or through the Agent SDK can all receive a setting from one place in a Claude apps gateway policy. That place is the policy's `cli` key in `gateway.yaml`. Claude Desktop's Code tab isn't in that list of three. An administrator who needs to cover it has to consider separately whether the policy should use `cli` or `code`.